**`claude-3-5-sonnet-20240620` and haiku models in the Anthropic TypeScript SDK**

`claude-3-5-sonnet-20240620` is a model ID that the Anthropic TypeScript SDK (anthropic-sdk-typescript) added in version 0.24.0, released on 2024-06-20. Haiku models were added on two other occasions in 2024. Version 0.18.0 (2024-03-13) added a haiku model, and version 0.32.0 (2024-11-04) added a new haiku model.